A Claude Tag custom gateway connection works by Anthropic calling the organization's registered endpoint directly. Each of those requests carries a Claude Tag identity token, which Anthropic attaches as a bearer token in the `Authorization` header. The sample gateway in the `anthropics/claude-tag-wif-gateway-sample` repository receives these requests and validates every incoming token, rejecting anything that fails with a generic 401.